**Fixing a bug in the checkout next door**

Hana keeps two git worktrees of one game engine side by side: `engine/` for feature work and `engine-hotfix/` for urgent patches. With Claude Code running in `engine/`, she asks Claude to edit a shader file over in `engine-hotfix/`. The shader conventions she scoped to those file types never come into play, so she retypes them in chat.

Her conventions live in a path-scoped rule, a file in `.claude/rules/` whose `paths` patterns decide which files it applies to. For a project rule, those patterns are relative to the directory containing the rule's `.claude` folder. To have path-scoped rules load for files in a sibling git worktree, Claude Code gives her two options. She can start Claude Code inside `engine-hotfix/`, or she can keep the current session and move it to that worktree with the `/cd` command.